A developer building a configuration-drift monitor for a retail chain writes a test that strips the key from each request and expects one consistent error. Most calls return 404 `Not found`, but two return 401, and the test fails.

Both results are correct behavior for Anthropic's Compliance API. A request with no key, or with a key that is neither a Compliance Access Key (`sk-ant-api01-...`) nor a Console Admin API key (`sk-ant-admin01-...`), normally gets a 404 `not_found_error` with the bare message `Not found`. Two endpoints answer such requests with 401 `authentication_error` instead:

```text
GET /v1/compliance/organizations/{organization_id}/settings
GET /v1/compliance/organizations/{organization_id}/security_posture
```

The second is the Security posture endpoint. The test should expect 401 and `authentication_error` on these two paths, and the monitor's handler should match on status code and `error.type` so that it catches both forms.